Permanent archival of deployments can follow from a single apply that both swaps in a new agent and updates the deployments to use it. The cause, in the Anthropic Terraform provider, is ordering: by default Terraform destroys the old agent before the rest. Any destroy or replacement of an agent archives all of that agent's deployments for good, and nothing in the plan output warns you about it.